Collecting Claude's reasoning in one string and its answer in another requires knowing which kind of content each streamed piece is. The outer event type does not settle it, because both kinds come as `content_block_delta` in the Claude API TypeScript SDK. The deciding value is `event.delta.type`: for `"text_delta"` the content sits in `event.delta.text`, and for `"thinking_delta"` it sits in `event.delta.thinking`.

```typescript
// stream is the result of client.messages.stream({ ... })
let reasoning = "";
let answer = "";

for await (const event of stream) {
  if (event.type !== "content_block_delta") continue;
  if (event.delta.type === "thinking_delta") reasoning += event.delta.thinking;
  if (event.delta.type === "text_delta") answer += event.delta.text;
}
```